**Design note: launch and version rules for our MCP reference servers**

**Context.** Our team assistant uses three official Model Context Protocol (MCP) reference servers: Memory, Git and Time. Time is included because the team works across several regions and that server provides time and timezone conversion. This note fixes how any reference server we adopt is launched and versioned.

**Decision 1: the launcher follows the implementation language.** TypeScript-based servers run directly with `npx`, as Memory does:

```bash
npx -y @modelcontextprotocol/server-memory@2.2.2
```

Python-based servers run with `uvx`, which is the recommended tool for them. Git is our example:

```bash
uvx mcp-server-git@2026.11.27
```

`pip` is the supported alternative for Python-based servers. It takes an install command followed by a run command:

```bash
pip install mcp-server-git==2026.11.27
python -m mcp_server_git
```

We default to `uvx` and use `pip` only where a machine lacks it.

**Decision 2: every launch names an exact version.** This exact version is the pin, and the rule holds for `npx`, `uvx` and `pip` alike. The person adding a server looks up the current version on the package's npm page or PyPI page and writes that number into the command.

**Decision 3: pins move for security fixes.** A pin is not permanent. Once a security fix for a package is released, its owner updates the version in our commands and configuration.

**Known limit.** A pin fixes the version of the named package only. The dependencies of `mcp-server-git` or `@modelcontextprotocol/server-memory` are not covered by the version in the command.